**Sonnet 5 agent, `system.message` events: supported?**

*I figured anything with a 5 in the name would handle it.*

Claude Sonnet 5 is the exception: it does not support `system.message`, the Claude Managed Agents (beta) event that appends system-level context to a session for the current turn and later ones. Within the Sonnet line, support starts at Claude Sonnet 5.5. The supported models are:

- Claude Fable 5.2, Claude Fable 5.1 and Claude Fable 5
- Claude Mythos 5.2, Claude Mythos 5.1 and Claude Mythos 5
- Claude Opus 4.8 and later
- Claude Sonnet 5.5 and later
- Claude Haiku 5.5

Support is checked against the agent's primary model only. If your agent's primary model is Claude Sonnet 5, switch it to one from this list before relying on the event.